**Giving one session one exact revision of a codebase**

Two sessions may need different revisions of the same project, each in its own self-hosted sandbox under Claude Managed Agents (beta). Expecting Anthropic to mount the GitHub repository won't work, because repositories aren't mounted into sandboxes that you host. Identify each revision yourself with a reference such as its commit SHA, and have your own launch code, a spawn script or `--on-work` handler, stage the matching files. The place to pass that SHA is the `metadata` field of each session, spelled `Metadata` if you use the C# or Go SDK.